The agent lifecycle in Claude Managed Agents has three parts: create once, run many, update in place. Creation happens a single time and yields an ID. Running means starting any number of sessions that reference this ID. Updating means modifying the existing agent when its configuration needs to change. The pattern follows from what an agent is, a persistent and versioned resource, as opposed to a parameter supplied per run. Making a new agent for every run defeats the versioning model.